**Q: What is actually inside the skills of the Fastly Agent Toolkit, and what mistakes are they supposed to prevent?**

Every one of the six skills supplies curated reference documentation, and the coding agent consults it while working on Fastly projects. Fastly's listing in the Claude plugin marketplace says this helps the agent avoid common pitfalls, and it names four as examples. They are VCL scope violations, incorrect placement of the Vary header, missing `local_server` configuration, and deprecated syntax. The claim is Fastly's own, and it is that the documentation helps the agent avoid such errors, not that it rules them out.